Every time Tomás edits his prompt, he reruns a plain loop that sends tickets to Claude one after another, then counts matches in a spreadsheet. The wait discourages him from experimenting. The Python function `evaluate(X, y, classifier, batch_size)` in the Claude Cookbook guide "Classification with Claude" (May 19, 2024) replaces that routine. It runs the classifier on all test examples with concurrent execution for speed, calculates accuracy metrics, and generates a confusion matrix, a table of true labels against predicted ones.

`X` holds the ticket texts, `y` holds the expected labels, and `classifier` is a function that takes one text and returns a label. The `batch_size` parameter controls how many API requests run concurrently and defaults to the constant `MAXIMUM_CONCURRENT_REQUESTS`, as the signature shows:

```python
def evaluate(X, y, classifier, batch_size=MAXIMUM_CONCURRENT_REQUESTS):
```

Tomás calls `evaluate(X_test, y_test, my_classifier)` with his own texts, labels and function, adding `batch_size` only to override the default.